`/fix-csp-compliance` is the skill in the UI5 Modernization plugin that handles CSP (Content Security Policy) compliance, and `/fix-bootstrap-params` is the one that handles bootstrap parameter updates. The plugin is listed in the claude.com marketplace as a toolkit for SAPUI5 and OpenUI5 applications, and these two are part of its set of 19 specialized fix skills.